Interleaved thinking places thinking blocks in the responses of a Messages API tool loop, and the application should leave them in place. The feature is Claude's reasoning between tool calls. Each response is sent back whole as the assistant message ahead of the next `tool_result`. In Python, a first response looks like this, with any thinking blocks from it kept alongside the call:

```python
# Claude's first response. Send it back whole, with any thinking
# blocks.
{
    "role": "assistant",
    "content": [
        {
            "type": "tool_use",
            "id": tool_use_id,
            "name": "get_record",
            "input": {"id": "MUG-7"},
        }
    ],
}
```